"We already run an open-source login server, so can it also decide which of our AI agents may call the warehouse tools?" The question came from the lead engineer at a cold-storage logistics firm. Its agents run on a self-hosted Claude Managed Agents deployment, and the login server is Keycloak.

Keycloak fits the job. It is an identity and access management server that can run as an authorization server, and it can accept the workload authorization grants that the deployment signs. It doesn't check three things, though: `typ`, `agent_id` and `resource`. The setup makes up for each one. A dedicated realm replaces the `resource` check, a required `platform` claim replaces the `typ` check, and one user per agent replaces the `agent_id` check. The engineer therefore skips no setup step and keeps every Keycloak default that the steps don't change.